While testing a new telemetry pipeline, Gabriel keeps flipping Claude Code between printing metrics to the console and shipping them to his collector, restarting each time to compare the two. He would like both outputs from the same session.

Claude Code can send metrics to multiple exporters at once. The `OTEL_METRICS_EXPORTER` environment variable accepts a comma-separated list, so he names both and sets the variables before running `claude`:

```bash
export CLAUDE_CODE_ENABLE_TELEMETRY=1
export OTEL_METRICS_EXPORTER=console,otlp
export OTEL_EXPORTER_OTLP_PROTOCOL=http/json
```

Here `console` and `otlp` (the OpenTelemetry export protocol) are both active, and `OTEL_EXPORTER_OTLP_PROTOCOL` makes the OTLP exporter use `http/json`. To confirm the collector side, Gabriel starts a session and looks in his backend for the `claude_code.session.count` metric.